**My serializer emits `null` for unset fields rather than dropping them. Does that matter when patching a `multiagent_20261001` block?**

It matters a lot. When `agents.update()` in Claude Managed Agents (beta) sends `multiagent_20261001` to an agent that already has that type, the update is merged into the stored block. A key that you leave out keeps its stored value. A key that you send as `null` returns to its default, and so does every key nested inside it. Your serializer would be resetting settings that you never meant to touch, so configure it to drop unset fields.

Lists behave differently from objects in this merge. A `predefined_agents` list, which names existing agents that can be run, replaces the stored list when you send it. To add or remove one entry, send the complete list that you want stored.